Harshal Pimpalkhute, Principal Product Manager for Cortex AI at Snowflake, spoke about the future of enterprise data in Anthropic's Snowflake case study. Pimpalkhute said: "By combining Claude's reasoning, planning, and problem-solving with Snowflake's platform trusted by over 10,000 organizations worldwide, enterprises can unlock their data's potential with Cortex Agents and large-scale data processing."